Phone numbers for an AI phone agent can be found and provisioned without leaving Claude, and a user who already has SIP/VoIP (internet telephony) numbers can bring those instead. Both routes, searching for a new number and using one's own, are offered by the ThunderPhone connector, which links Claude to a workspace on the ThunderPhone voice AI platform.